**Q: We already have analytics tools, and now we have AI assistants. Why would a startup like Kepler think financial research still has an unsolved problem?**

Anthropic's April 30, 2026 article on Kepler frames the gap as verification. Every figure in a regulatory filing, deal pitch or research report has to be verifiable against source documents. Traditional tools can pull data, but analysts still do the verifying, and an analytics system can't interpret a freeform question or decompose it into steps. AI systems can do that interpretation. They handle it in the same step as the computation, however, so the numbers are generated by the model, which can make mistakes. Kepler's answer was deterministic infrastructure for verification, with Claude as the reasoning and interpretation layer.